**Choosing between trusting and asking in the configuration window**

An admin working in Claude Desktop's in-app configuration window can pick **Trust**, **Ask each user**, or **Not set** for values that a bootstrap server (the organization's configuration endpoint) delivers. These three choices are available from version 20.10192.0 onward. They appear in the menu labeled **Trust bootstrap-delivered settings**, and the configuration key behind that menu is `trustBootstrapDelivery`.